**Renaming gateway sign-in settings without rushing**

Tomás, a desktop administrator at a publishing house, inherited a Claude Desktop profile whose gateway login settings use older names. Some laptops update slowly, and he wonders whether he must rewrite the profile this week.

He does not have to. Claude Desktop v2.7032.0 (2026-09-22) deprecated three gateway spellings, but it set no end date, and the originals keep working. The replacements are:

- `inferenceCredentialKind: "interactive"` together with `inferenceGatewayOidc` becomes `"external-idp"`. Releases 2.7032.0 and later already read the original spelling that way.
- `inferenceGatewayOidc` becomes `inferenceIdpOidc`, used with `inferenceCredentialKind: "external-idp"`.
- `inferenceGatewayOidcAuthFlow` becomes `inferenceIdpAuthFlow`, used together with `inferenceIdpOidc`.

All three carry the same condition: switch only once every desktop in the fleet is on 2.7032.0 or later. Tomás leaves the old names in place until his slowest laptop reaches that version, then makes the changes.